# Decision Guide: Does the Meeting-Details-with-Events Pattern Fit?

The partner-built Zoom plugin in the anthropics/knowledge-work-plugins GitHub repository documents a common integration pattern in `skills/general/use-cases/meeting-details-with-events.md`, titled "Meeting Details with Event Subscription". The questions below help decide whether that guide covers a given project.

**Does the app need both stored meeting information and live updates?** The pattern fetches meeting information from the Zoom REST API and then listens for webhooks, Zoom's real-time notifications, about starts, ends, joins and departures. It uses the zoom-rest-api skill for the retrieval and then the webhooks skill for subscribing to and receiving events, in that order.

**Do the app's tasks match the events?** The guide pairs each event with an action:

- Updating status and notifying users follows `meeting.started`.
- Tracking attendance relies on `meeting.participant_joined`.
- Logging departure times relies on `meeting.participant_left`.
- Finalizing records and triggering post-processing follows `meeting.ended`.

**Can the prerequisites be met?** The Zoom app must use either OAuth or Server-to-Server OAuth and hold the `meeting:read` scope for the REST API. It also needs event subscriptions configured for meeting events and an HTTPS endpoint where webhooks arrive. For scope validation and permission checking, the guide refers readers to Authorization Patterns.

**Does the project require heavier orchestration?** Token refresh locks, retries, queue-based webhook handling, and circuit-breaker and reconciliation fallbacks are what the guide calls implementation-heavy orchestration patterns. It leaves them to separate reference files in the plugin, so a project that depends on them has to read those files as well.